**One provenance line for the upgrade pull request**

A reviewer who sees a name one character away from `httpx` may suspect a typosquat and block a Python project's upgrade to `anthropic` 1.x. A single line in the description settles it: the package is the SDK's own HTTP dependency, a maintained fork written by the original author of `httpx`, published by Pydantic, with versions in the 2.x line. Its name is `httpx2`, and its repository is `github.com/pydantic/httpx2`.